**Q: We're moving our third-party platform deployment of Claude for M365 to the Enterprise Admin Console. Do members' existing chats carry over?**

Some do. After a member connects, conversations made through that same connection move to their Claude account the next time the add-in loads. Conversations tied to a Microsoft account wait until Office confirms that account. Anything made through another connection, such as an earlier gateway URL, stops appearing and remains on disk.

Warn your Outlook users before the move. The steps that members follow ask them to sign out first, and that sign-out deletes all Outlook conversations in the same storage.